"Is image input on Google Cloud base64-only?" has no single answer for Claude vision, because it depends on the offering. The restriction to base64-encoded images, together with a request size limit below that of the Claude API, belongs to Claude Models on Google Cloud (Google managed). No such restriction is noted for Claude Models on Google Cloud (Anthropic managed). Vision is stable on each of the two.